**Select org units** is the **Scope** option in the Google Admin console for allowing the Claude Console app of Claude Models on Google Cloud (Anthropic managed) for the people who hold `roles/claude.admin`. After clicking it, the administrator clicks **Include organizations**, selects the checkbox for each organizational unit those people are in, and clicks **Select**. The alternative, leaving the top organizational unit selected, covers everyone.